**I've copied the tunnel token from the Console and have `data/tls.crt` and `data/tls.key` on disk. How do these get into Kubernetes for the MCP tunnel chart?**

They go into two generic Secrets in the `mcp-tunnel` namespace. This applies to a manual install of the Anthropic Helm chart for MCP tunnels (Claude Platform, research preview), where no setup component creates them for you.

```bash
kubectl create namespace mcp-tunnel --dry-run=client -o yaml | kubectl apply -f -
kubectl -n mcp-tunnel create secret generic mcp-tunnel-token \
  --from-literal=tunnel-token='eyJ...'
kubectl -n mcp-tunnel create secret generic mcp-tunnel-cert \
  --from-file=tls.crt=data/tls.crt \
  --from-file=tls.key=data/tls.key
```

Substitute your real token for `eyJ...`. The first line creates the namespace, and it is a no-op when the namespace is already there, so you can run it without checking.